A document may turn up in SharePoint's own search and still be missing when Claude looks for it through the Microsoft 365 connector, which reaches SharePoint with work or school accounts. This mismatch is one to take to your Microsoft 365 administrator. Refer them to the Claude help center and the entry named "Claude doesn't find files that SharePoint search finds".